**Unapproved permissions requested: where it appears**

**Unapproved permissions requested** comes from Slack and is not a reply from Claude. While setting up or updating the Claude app for Claude Tag, it can show in two places. One is the consent screen after **Add to Slack**, even for a workspace admin who approved the app before. The other is the pending status on the Claude entry under **Settings & administration** → **Manage apps** → **App requests**, in workspaces that require admin approval for apps.